**Pre-flight question: what leftover config blocks startup when self-hosted Claude Managed Agents is upgraded from 0.17.0 or older?**

Check three sign-in and key settings:

- **Plain HTTP issuers.** Any `issuer_url` beginning with `http://` keeps the new release from starting. The quickstart's mock sign-in provider is exempt.
- **The sample key.** The new release won't run while the server API key is still `<pick-a-strong-server-api-key>`, a publicly known value.
- **Unsafe `roles` entries on a shared issuer.** This concerns identity providers, such as Google or GitHub Actions, that use one `issuer_url` for all their customers. Certain unsafe entries stop the server from starting.

Don't read a clean start as approval of your `roles` entries. That check catches some unsafe entries and misses others, so review them yourself.